Leaders at Mid-Ohio Food Collective need to stay up to date on crop losses and surpluses, fuel and utility prices, rule changes in Ohio and other states, and shifts in the environment and technology. "We use the APIs to help us do that fundamental research on a recurring basis so we can stay current and keep our leadership team current on conditions that could be affecting the neighbors we serve," said Mark Mollenkopf, Director of Software Engineering, in Anthropic's case study. A single developer set up this repeated scan of news and publications as a research environment on the Claude API.